The `inference_geo` parameter, like `speed`, changes what a Claude API request costs: a request that sets it is billed at a premium over the standard rate. Parameters with this effect are called price modifiers, and the pair should not be treated as the complete list, since another parameter may carry a premium too. The applicable rates are published on Anthropic's Pricing page. Token counts alone do not show whether a modifier was set, so a cost review looks for them in the request code.